# Sequence of a draft: Steps 3 to 4.5 of the board-minutes skill

The board-minutes skill in the corporate-legal plugin of Anthropic's claude-for-legal repository moves from collecting documents to drafting to a check before adoption.

**Step 3: Materials.** Claude is told to request the agenda, any pre-reads, and any board slides or management presentation, because agenda items and resolutions come from them. A rough agenda is enough to give the minutes their structure.

**Step 4, format.** Drafting follows the house format in `~/.claude/plugins/config/claude-for-legal/corporate-legal/CLAUDE.md`, and a generic format is ruled out as a default. The seed minutes, the user's own samples, are the template for structure, header, resolution language and depth of discussion. That extends to exact phrasing: "RESOLVED, THAT," "BE IT RESOLVED" and "RESOLVED" alone are matters of house style and may not be swapped.

**Step 4, order of the document.** Adapted to the house format, the standard structure runs:
1. Header block (meeting type or committee, company name, date, location)
2. Opening
3. Attendees
4. Approval of previous minutes
5. One section per agenda item
6. Adjournment
7. Signature block, with a secretary line and, in some formats, a chair countersignature

**Step 4.5: Consequential-action gate.** A user whose Role is Non-lawyer is asked about attorney review before adoption. One who has not had that review receives a brief for an attorney. It covers what was decided, what the draft captures against what remains a placeholder, and open attendance, quorum or conflict questions. It lists risks: misstated resolutions, missing disclosures, quorum defects and privilege leakage in discussion summaries. It also suggests asking whether the discussion depth suits the board's practice, whether exec-session notes are properly segregated, and whether any items need more documentation.